**What states can a workflow run be in?**

*Building a status badge for Claude Managed Agents workflow runs. What values do I need?*

Three: running, idle, and ended. In Claude Managed Agents (beta, header `managed-agents-2026-04-01`), a workflow is a program that an agent writes to run many agents and combine their results, and a workflow run is one execution of it. Idle means the run is paused.

Your badge needs two possible starting values. A run normally begins as running when the agent starts it. If the agent starts the run after the session's budget has already been reached, the run begins as idle instead, so don't hardcode running as the first state.